An interior-design app for visionOS 27 discusses the same floor plan with a client over several weeks. Its developer hopes to upload the plan to Anthropic a single time and point to it in later conversations, and is hunting through the Swift package for an upload call.

That goal describes the Files API, and it is out of reach through Claude for Foundation Models, the beta package that makes Claude a server-side model in Apple's Foundation Models framework. Apple's provider protocol cannot represent the Files API, and the package exposes only what the protocol can express.

Pictures have a supported route. Models whose capabilities include image input declare the framework's vision capability. The app passes the floor plan as image content through the framework's standard session API, and the package converts it to the Claude API's image format.